**Analytics chat, the Analytics API and exported spend reports versus the invoice**

Analytics chat, the Analytics API and the spend reports exported from the analytics dashboard should each closely match a Claude organization's invoice. Spend grouped by project tag is an exception and may not match it. In the Analytics API export, the cost and usage endpoints include both the discounted price and the list price.